**If the gap analysis finds we already meet every requirement of a new AI law, can Claude skip the write-up? It seems pointless to document nothing.**

It should still write it. The reg-gap-analysis skill in the ai-governance-legal plugin of Anthropic's claude-for-legal repository compares an AI regulation with a team's governance posture, and it tells Claude to produce the dated markdown document even when the conclusion is "no gaps, we're compliant." The skill gives two reasons. First, the document is useful evidence that the team looked at the regulation. Second, it serves as a useful baseline when the regulation is amended later. A clean result gets recorded just as a result with gaps does.